A freelance developer named Tomás has inherited a client's Quarkus project and has also been asked to start a second one from scratch. Before adding anything to his AI coding agent, he wants to know which parts of the job a helper would cover, from setting up the new project to looking things up in the docs.

The Quarkus Agent plugin, made by Quarkus, spells this out in its Claude marketplace listing. The plugin is an MCP server for AI coding agents, and the listing says it provides tools in five areas:

- project scaffolding
- dev mode lifecycle
- extension skills
- Dev MCP proxy
- documentation search

Tomás matches these against his needs. Project scaffolding corresponds to starting the second application, and documentation search corresponds to his lookups. The remaining Quarkus Agent tools cover the dev mode lifecycle, extension skills, and the Dev MCP proxy.